**Plain `office_agents` means Microsoft 365, doesn't it?**

*My report maps every Compliance API local session with `product_surface` equal to `office_agents` to Claude for Microsoft 365. The name says "office", so that seemed safe.*

That mapping can be wrong. `product_surface` identifies the product behind a local session in a Claude Enterprise organization, and the bare value `office_agents` means the specific app was not recorded. The session may have come from Claude for Microsoft 365, or from one of the Claude add-ins for Google Docs, Google Sheets, or Google Slides.

No other field in the response settles which one it was. Only suffixed values, such as `office_agents/excel` or `office_agents/google_sheets`, name the app. Give the bare value its own category in your report, labeled as an add-in with the app unknown, and don't count it as Microsoft 365.